Tool use, the Claude feature that lets the model interact with external tools and APIs, reached general availability on May 30, 2024. Anthropic's announcement that day, titled "Claude can now use tools," said the feature covered the entire Claude 3 model family. It was offered on three platforms: the Anthropic Messages API, Amazon Bedrock, and Google Cloud's Vertex AI.